Told that requests must go through the team's own API address, a backend developer opens `~/.claude/.credentials.json` on his Linux box and looks for a place to type the URL.

That file is the wrong place. Claude Code manages `.credentials.json` itself through two commands: `/login`, which signs him in, and `/logout`, which signs him out. When he wants to change the stored login, those are the commands to type at the Claude Code prompt.

Routing is a separate matter, handled by an environment variable. To send Claude Code's requests through a custom API endpoint, he sets `ANTHROPIC_BASE_URL` to the team's address and leaves the credentials file alone. On a managed machine restricted by the `allowedProviders` setting (v2.1.285 or later), an administrator allows a gateway or proxy by listing `"customEndpoint"` and setting its URL in the managed `env` block.